**`rescheduling` contrasted with `terminated` and `running`**

`rescheduling` reports that a Claude Managed Agents session (beta) hit a transient error and that a retry is happening automatically. It differs from `terminated`, which says that the session has ended, for one of two reasons: an unrecoverable error or archiving. It also differs from `running`, the status shown while the agent is actively executing. Of the two statuses connected with errors, only `terminated` means that the session is over.